Sandbox code that triggers a Claude Code routine in another organization has to be relocated no matter what relationship you set up with that organization. So does code making a Claude API call that fails with a key from any organization. In Claude Managed Agents (beta), these are the two exceptions to the option that otherwise lets another organization's keys and tokens work in your sandboxes, which is adding it as a trusted organization.